Pub quiz hosts subscribe to an app that generates trivia rounds, and they keep requesting a "this month in the news" round. The developer, working in spring 2027, needs to know how recent the model's own knowledge is before promising the feature.

For Claude Sonnet 5.6, two dates are published and they match: the reliable knowledge cutoff is October 2026, and the training data cutoff is also October 2026. The reliable knowledge cutoff is the date through which a model's knowledge is most extensive and reliable. The release date of December 21, 2026 is later than both, so it should not be mistaken for either.

Rounds on history or on events through October 2026 fall within that range. For this month's news, the app should place the facts in the prompt and have Claude Sonnet 5.6 write questions from them.